Forecast and invoice disagree at a genealogy service. The founder assumed that reused family-archive text on Claude Sonnet 5.5 would cost a tenth of normal input, $0.20 per million tokens, yet that line came in at half the estimate.

Prompt caching reads are priced as a share of each model's base input price, and the share varies:

- 5%: Claude Sonnet 5.5, Claude Sonnet 5.6, Claude Opus 5.5, Claude Opus 5.6
- 2.5%: Claude Fable 5.1, Claude Fable 5.2, Claude Mythos 5.1, Claude Mythos 5.2
- 10%: the general rate for other models

Five percent of Claude Sonnet 5.5's $2 input price is $0.10 per million tokens, which explains the gap. The forecast needs a rate per model. Claude Opus 5.6 (5% of $4) and Claude Fable 5.2 (2.5% of $8) both come to $0.20.